A developer testing a quality-to-purchasing handoff sends two nearly identical payloads. One omits the list of contrary findings and is stopped. The other includes the list with nothing in it and goes through. He suspects a bug.

This behavior is what the claude-for-manufacturing plugin's supplier-caused flag contract specifies. The `supplier-quote-request` skill treats a missing `evidence_against` field and an empty one as different cases. When the field is absent, the skill blocks, because the absence means that the producer, `root-cause-capa`, did not follow its own discipline of ranking causes with supporting and contradicting evidence. When the field is present and empty, the skill degrades: it proceeds, and it states that no contradicting evidence was found. The developer's tests should expect a block in the first case and, in the second, continued work with that statement attached.